A freelance developer's Claude Code mod reads a saved counter by calling `$.store.get`. In his test he copies that text exactly, dollar sign included, as the name of the fake answer he registers.

The `claude-code/testing` kit expects a shorter name. A stub, meaning a hook that answers in Claude Code's place during `claude plugin test`, is registered with the test's `on` argument. For a mods API call, the stub is named without the `$.` prefix:

```typescript
on('store.get', () => ({ value: 7 }))
```

A stub registered as `store.get` answers the mod's `$.store.get`, which here resolves to `7`. The same rule covers model calls: a stub registered as `model.complete` answers the mod's `$.model.complete`. If the mod makes a call that no stub answers, a failed test's output shows `no implementation for` followed by the call's name.